**Purview labels only, no file bodies. Possible?**

Yes. With file checks (in beta for Claude Enterprise organizations), Anthropic reads the sensitivity labels of a covered claude.ai upload and includes them in the file frame, the request that goes to your AI security server. That happens whether or not **Send file content** is on.

With the setting off, your server receives metadata and labels without the content, and your security team can decide from the Microsoft Purview sensitivity label (MIP label) without inspecting the full file. One case yields no labels: a file over your organization's size limit produces no file frame at all.